A startup's finance lead has one AI budget and two requests against it. One request covers the features customers use every day, and the other covers the engineers who are building what comes next. He wants a rule of thumb from someone who has made that split.

Shopify's Chief Technology Officer, Mikhail Parakhin, gives his rule for spending on AI on Office Hours with Boris Cherny, the claude.com series of talks with technical leaders. The rule has two parts: save money on production by using cheaper models, and invest in development. Applied to the finance lead's case, the live features would run on cheaper models and the investment would go to the engineers' building work. In the same episode, Parakhin describes how Shopify built a prediction system to help merchants be more successful.